An organization that needs to rename an existing OpenTelemetry export target, point it at a different endpoint, stop or restart its deliveries, or alter the workspaces it covers does all of this with one Claude API call. The request uses the POST method and places the destination's `tdst_...` ID at the end of the path, and the response body is a `TelemetryDestination` object. That call is Update a Telemetry Destination: `POST /v1/organizations/telemetry_destinations/{destination_id}`.